The Admin API on Claude Platform has two eligibility limits. It isn't available to organizations on the claude.ai Team plan, and an individual Claude Console account can't create an Admin API key. An individual account must first set up an organization on the Organization settings page of the Claude Console, at `platform.claude.com/settings/organization`. If the company already has a Claude Console organization, the Admin API can be used with that organization.